**Changing or removing an existing encryption key registration**

To work with one registered encryption key on Claude Models on Google Cloud (Anthropic managed), a caller addresses `/v1/organizations/external_keys/{external_key_id}`. Reading the registration with `GET` needs `externalKeys.get`, changing it with `POST` needs `externalKeys.update`, and removing it with `DELETE` needs `externalKeys.delete`. Without the ID in the path, `POST` adds a registration under `externalKeys.create` and `GET` lists the organization's registrations under `externalKeys.list`. The single predefined role that allows these operations is `roles/claude.admin`.